**`RequestLocalRecordingPrivilege()`**

`RequestLocalRecordingPrivilege()` is the method on the Zoom Meeting SDK recording controller (`IMeetingRecordingController`) that asks the host for permission to record locally. Participants who are not the host need to request that permission first. In the Windows local-recording example of the partner-built Zoom plugin, from Anthropic's knowledge-work-plugins repository, the app makes this call when `StartRecording()` returns `SDKERR_NO_PERMISSION`, as this case from its `switch` shows.

```cpp
case SDKERR_NO_PERMISSION:
    std::cerr << "No permission to record" << std::endl;
    g_recordController->RequestLocalRecordingPrivilege();
    break;
```